**Q: Why does the same oversized request fail on Claude Opus 4.1 but go through on Claude Opus 5.6?**

The two models test different things against the context window. Claude Opus 4.1 adds your input to `max_tokens` (Java and PHP: `maxTokens`; C# and Go: `MaxTokens`) and returns a 400 error if the total exceeds the window, unless the request sends the `model-context-window-exceeded-2025-08-26` beta header.

Claude Opus 5.6 accepts the request as long as the input fits. If the response then fills the window, it stops with the stop reason `model_context_window_exceeded`. Code that counted on the 400 error from Claude Opus 4.1 has to handle that stop reason after the move.